"Let's call anything over half a second a win," suggests the maintainer of a podcast show-notes tool built on the Claude API. The number is a guess, and a measured latency search, which weighs many latency changes on the project's eval, replaces such guesses with a measurement.

He runs the unchanged current setup, called the baseline, twice side by side over the same episodes. The gap between those two runs is the noise, and it is read in two units: seconds and quality. With the noise known before any comparison, he writes the decision rules with real figures filled in.

That doubled run has two further uses. It feeds the pricing of the plan, and it feeds the check of the eval itself, which comes before every search.